One-time or non-recurring items in an SEC filing should be noted for normalization when its data goes into a three-statement model. The same extraction should establish the reporting currency and whether figures are in thousands or millions, take the debt maturity schedule from the notes, and capture depreciation and amortization (D&A) detail or useful life assumptions. These four tasks are among the checklist items in the 3-statement-model skill's SEC filings reference, within the model-builder plugin of Anthropic's anthropics/financial-services repository.